Worktree isolation, which normally moves a Claude Code background session into its own git worktree before it edits files, is skipped in five cases:

- You sent an already open session to the background with `←` or `/background`; it keeps editing where it was working.
- The session is already inside a linked git worktree.
- The file being edited is inside a linked git worktree, such as one the session or its subagent made with `git worktree add`.
- The working directory isn't a git repository and no `WorktreeCreate` hook is configured.
- The write is outside the working directory.